**Q: I've used integrations that route every change through one generic edit call. I'm guessing the Whimsical plugin for Claude does the same?**

It doesn't. The Whimsical plugin lists separate edit tools for different types of content: edit_board, edit_doc, edit_mindmap, edit_sequence_diagram, edit_flowchart and edit_wireframe. Their names cover boards, docs, mind maps, sequence diagrams, flowcharts and wireframes, one tool per type. These six are part of the 24 tools on the plugin's Claude marketplace page. Other tools on that page also mention a content type in their names, such as add_board_content and layout_flowchart, and edit_comment is listed for comments.